When the renderer command `/tui` is the first thing typed in a new Claude Code session, there is no conversation for the restart to reopen. If that restart fails, the message leaves out any mention of a saved conversation or `/resume`, and running `claude` again in the shell is all that's needed. The wording in this case is `Claude Code couldn't restart. Start Claude Code again.`